# Which Claude Opus versions offer adaptive thinking on Foundry and Google-managed Google Cloud

Opus coverage shows clearly how much the deployment platform matters for adaptive thinking, the mode in which Claude determines for each request whether to reason and for how long, with no token budget set by the developer. The table compares three platforms, all through the Messages API.

| Model | Claude Models on Google Cloud (Google managed) | Microsoft Foundry (hosted on Anthropic) | Microsoft Foundry (hosted on Azure) |
| --- | --- | --- | --- |
| Claude Opus 5.6 | Available | Available | Not listed |
| Claude Opus 5.5 | Available | Available | Available |
| Claude Opus 5 | Available | Available | Available |
| Claude Opus 4.8 | Available | Available | Available |
| Claude Opus 4.7 | Available | Available | Not listed |
| Claude Opus 4.6 | Available | Available | Not listed |

The first two columns match row for row. That holds beyond Opus: Google-managed Google Cloud and Anthropic-hosted Foundry have exactly the same 17 models for adaptive thinking, drawn from the Claude Fable, Mythos, Opus, Sonnet, and Haiku families. Six of the 17 are the Opus versions above.

The Azure-hosted column keeps half of them. Its gaps fall at both ends of the numbering, with 5.6 missing at the top and 4.7 and 4.6 missing at the bottom, so a rule such as "4.8 or higher" gives the wrong answer for Claude Opus 5.6.

A team that wants one model to work under either Foundry hosting option has seven candidates. Three are Opus versions: Claude Opus 5.5, Claude Opus 5, and Claude Opus 4.8. The other four are Claude Sonnet 5.6, Claude Sonnet 5.5, Claude Sonnet 5, and Claude Haiku 5.5.